Marta maintains a PHP booking application for a chain of climbing gyms. Her dependency tool keeps offering a jump from a 0.x release of the Anthropic library to 1.0.0, and she wonders whether she can accept it on a Friday afternoon like any other bump.

She should plan it as a real migration. Version 1.0.0 of the Anthropic PHP SDK (anthropics/anthropic-sdk-php), released on 2026-10-21, added support for the new API version 2026-10-21, and that change was marked as breaking. Marta should therefore test her Claude calls against 1.0.0 before she deploys it.

The same release made two additions to listing spend limits: a `workspace_id` filter and the `usage_tier` scope type. If her finance script pulls every spend limit and picks out one workspace's entries by hand, version 1.0.0 lets it filter on `workspace_id` in the list request.